**What the Mailtrap plugin is**

The Mailtrap plugin in the Claude marketplace is an MCP server, where MCP stands for Model Context Protocol. It gives AI assistants three abilities. They can send emails via Mailtrap's delivery API, they can test emails using Mailtrap's sandbox environment, and they can manage email templates by creating, updating, deleting and listing them.